**`required` and `enum` in a tool's `input_schema`**

`required` lists the parameters that a tool's input must contain, and `enum` limits a parameter to named values. This simple Claude API tool definition uses both:

```json
{
  "name": "get_weather",
  "description": "Get the current weather in a given location",
  "input_schema": {
    "type": "object",
    "properties": {
      "location": {
        "type": "string",
        "description": "The city and state, e.g. San Francisco, CA"
      },
      "unit": {
        "type": "string",
        "enum": ["celsius", "fahrenheit"],
        "description": "The unit of temperature, either 'celsius' or 'fahrenheit'"
      }
    },
    "required": ["location"]
  }
}
```

Only `location` appears in `required`. The `unit` string can be omitted, and when present it must be `celsius` or `fahrenheit`.